An IT analyst at a hospital has been asked to set up a coding trial on sandbox charts that mention supplies and devices. She has installed the Claude for Healthcare plugin and wants to know whether anything else must be hooked up before those items can be coded.

One more piece is needed. Supplies and devices fall under HCPCS Level II, and for Level II coding the plugin's `procedure-coding` skill requires an MCP connector named `hcpcs_codes`. The skill's README calls the connector "Required for HCPCS-II coding" and says the skill "will not propose Level II codes from memory."

Without that connector, the analyst should expect no Level II suggestions from the skill. CPT works differently, since its `cpt_codes` connector is optional. Her setup checklist puts `hcpcs_codes` first, and because the plugin is experimental, the trial stays on test systems with qualified human review.